A mobile developer at a language-tutoring startup has been asked to add live video lessons to the company's iPhone app. She opens Zoom's class reference, sees hundreds of pages, and wants to know which parts deserve her first week.

The iOS Reference Map for the Zoom Video SDK narrows the field. It is a reference file in the partner-built Zoom plugin, a Claude plugin in the GitHub repository anthropics/knowledge-work-plugins that routes users to the right Zoom references without making them read the whole doc tree first. The map's crawl covered 324 reference pages, and it names four API areas to focus on:

- session lifecycle and context models;
- delegate callbacks for participant and media state;
- audio, video and share helpers;
- chat/command and advanced control surfaces.

She can use these four areas as her reading list instead of going through the class index page by page.